An energy trading analytics company runs a retry job that resubmits any client whose safeguards request didn't go through. One client has been resubmitted every night for a week with the same result.

That client's user profile, retrieved with `GET /v1/user_profiles/{id}`, has a `programs.efs.status` of `rejected` (`Programs.Efs.Status` in the C# and Go SDKs). For Enterprise Frontier Safeguards (EFS) on Claude Platform, this value means approval was either declined or withdrawn, so it can also apply to a client who was approved earlier.

Marking the profile as eligible again doesn't alter a `rejected` status, which is why the retries accomplish nothing. The developer should stop resubmitting on `rejected` and have the system treat that client as a customer without EFS. Only `pending` means the decision is still open.